# Decision guide: sandbox timing and call timeouts for two workloads on self-hosted Claude Managed Agents

Four settings of a self-hosted Claude Managed Agents server decide when a session's sandbox can start and how long the server waits on a call. The right values depend on what the sessions do.

## Sessions that mostly converse

Suppose that many sessions answer a question and never call a tool that needs the sandbox. Set `scheduler.sandbox_claim` (`CMA_SCHEDULER__SANDBOX_CLAIM`) to `tool_call`. A worker can then start the sandbox only at the first tool call that needs it, and sessions without such a call use no sandbox.

## Sessions that reach for tools right away

Keep the default, `immediate`. A worker can start the sandbox as soon as the session is created, so the first tool call waits least.

## Which timeout to change

| What runs long | Setting | Default | What the server does |
| --- | --- | --- | --- |
| One MCP tool call | `limits.mcp_call_timeout` | `4m` | Gives up the call |
| Silence in a model call's response | `limits.stream_idle_timeout` | `5m` | Gives up that attempt |
| One model call, retries included | `limits.model_call_timeout` | `20m` | Cancels the call |

An MCP tool that needs six minutes exceeds the default, so raise `limits.mcp_call_timeout` for it. The two model settings measure different things. `limits.stream_idle_timeout` watches how long the response delivers nothing, while `limits.model_call_timeout` covers the call's whole running time, and retries use up part of it.

The matching environment variables are `CMA_LIMITS__MCP_CALL_TIMEOUT`, `CMA_LIMITS__STREAM_IDLE_TIMEOUT`, and `CMA_LIMITS__MODEL_CALL_TIMEOUT`. Make these changes in the server's YAML settings file, then restart the servers.